How can an application tell whether guidance from the Claude Messages API's beta advisor tool ran into its output limit? After `max_tokens` is configured on the `advisor_20260301` definition, plaintext and encrypted results alike report how the consulted model's call ended: `"max_tokens"` signals the cap was reached, and `"end_turn"` is the usual value. The field is `stop_reason`, which uses the top-level Messages API values and is absent when no cap was configured.